**Q: This is my first Zoom Video SDK app on Windows. My plan is to subscribe to each participant's video the moment they join. That's the right time, isn't it?**

No. The Windows rendering example in the Zoom plugin's Video SDK skill (anthropics/knowledge-work-plugins) warns that video may not be ready in `onUserJoin`, where subscribing returns Error 2 (Internal_Error). For the Canvas API, which lets the SDK render video directly to your window, the example gives a lifecycle of three steps. Subscribe to your own video in `onSessionJoin`. Subscribe to remote users in `onUserVideoStatusChanged`, and only when `status.isOn == true`, where `status` is the result of `user->GetVideoPipe()->getVideoStatus()`. Unsubscribe in `onUserLeave`.